Sprint throughput, task completion time and migration velocity are three of the impact indicators in Anthropic's article "How to scale agentic coding across your engineering organization." Sprint throughput lets teams with established DevOps practices correlate adoption timing with changes in feature delivery speed. Task completion time compares how long standard tasks take before and after implementation, a granular view of where agentic coding provides the most value. Migration velocity tracks the time required to modernize legacy systems; faster migrations free engineering resources for other priorities.